`ContentBlock::Thinking` and `ContentBlock::Text` are two variants of the `ContentBlock` enum in the beta Rust SDK for the Claude API. A response lists its blocks in `message.content`. The `Thinking` variant holds Claude's extended thinking in `block.thinking`, while the `Text` variant holds the answer in `block.text`. Looping over `&message.content` and matching on the variant reads each kind separately.

```rust
use anthropic::types::messages::ContentBlock;

for block in &message.content {
    match block {
        ContentBlock::Thinking(block) => println!("Thinking: {}", block.thinking),
        ContentBlock::Text(block) => println!("Response: {}", block.text),
        _ => {}
    }
}
```